**Python code often dispatches on type with a dict like `{type: fn}`. What TypeScript shape did the run1-toml report recommend for that?**

A `Map`. Amendment 5 of the run1-toml difference report in Anthropic's code-migration-kit-with-claude-code repository, which reviewed TypeScript ports of toml 0.10.2's encoder, proposed adding this mapping to rulebook section S2:

```
Map<string|Function, fn>
```

The keys would be `_py_type` tags plus constructor references for classes. The tags are:

```
'str' | 'bool' | 'int' | 'float' | 'list'
```

Under the proposal, `_py_type` becomes a shared, specified helper. The report's reason was that subclass contracts which mutate the dispatch table, namely the numpy and CommentValue cases, depend on this mapping.